**Where should the "wait for approval before deploying" rule live?**

*New to agents here. I have an async approval tool and a deploy tool on the Claude API. Can I just tell Claude in the prompt to wait until it sees the approval?*

Enforce the rule in your application's code, which is the main safeguard for risky steps like deploys, refunds and payments. With async tools, work on the conversation continues while a call is still running, so the deploy tool can be called before the approval or check has passed.

Claude's reading of a tool result shouldn't be what holds the step back, since injected text in another tool's output can imitate the approval. Make the function behind your deploy tool refuse to run until your own records show that the approval went through.